An IT administrator at a logistics firm has the ID of one local session and wants to read what was said in it from start to finish, in the order it happened. She isn't sure which request returns the conversation itself.

The Claude Compliance API has an endpoint for this, called "Retrieve local session messages." It reads the transcript of a single local session:

```
GET /v1/compliance/apps/sessions/local/{local_session_id}/messages
```

She puts the session's ID in place of `{local_session_id}` in the path and sends a GET request. By default the messages come back oldest-first, so the earliest turn appears at the top and she can follow the exchange chronologically without reordering anything. Each call covers one session, so a second session would need its own request with its own ID.